A sales operations developer stored a CRM credential so that Claude could query accounts from Slack. To be thorough, she also plans a separate rule permitting the CRM's host.

She should skip that rule. In Claude Tag (API in beta for Claude Enterprise organizations), a Bundle can hold credentials and domain entries, the allow and block rules for hosts. In an Anthropic-hosted environment, a matching Bundle credential already lets a request pass at its precedence level when no block entry there matches, so an allow entry for the same requests is unnecessary.

The extra entry also carries a risk. A request that fits both an allow entry and a credential usually receives the credential. In certain channels it can be sent without it, including channels with channel-only access, which can't draw on credentials from their workspace or a wider level. She leaves requests covered by the CRM credential without an allow entry.